# Worked example: asking Claude for a conference registration PDF

An organizer is preparing a three-day conference and wants attendees to register on an interactive PDF, meaning a form with fields that are filled in digitally. Claude needs to know the type of form, the information to gather, who will complete it, and which fields or sections belong in it. The prompt opens with the form type and audience:

> I'm organizing a three-day conference in June (Innovation Summit 2025) and need a professional registration form that attendees can fill out digitally.

Next comes one entry per section:

- **Attendee Information:** full name and email are required, while company/organization and job title are optional.
- **Registration Details:** a dropdown for ticket type with Full Conference Pass ($899), Single Day Pass ($349), Virtual Access ($199) and Student Pass ($99), checkboxes for Vegetarian, Vegan, Gluten-Free and Other, and a text field for additional dietary requirements.
- **Session Interests:** checkboxes for six conference tracks, among them Sustainability, Leadership and Data Science.
- **Communication Preferences:** one checkbox for event updates and another for sharing info with sponsors.

The prompt closes with appearance. It asks for a professional color scheme and a branded header for the "2025 Innovation Summit" at San Francisco Convention Center, June 15-17, with the contact address events@innovationsummit.com.

Before sending, the organizer attaches the required context, which is brand material and style preferences. Here that means two PDFs, the event's branding guidelines and its flyer. With these files Claude can match colors, text or layout, so the form feels cohesive with the other event materials.